When a student using Anthropic's law-student plugin says "new semester", "add a class", "update my profile", "change my [thing]" or simply "customize", they are asking to adjust their stored study profile. Such requests can touch study session cadence, bar prep subjects, outline preferences, learning style, current classes or seed materials like casebooks and graded essays. In the claude-for-legal repository, the skill intended for these requests is `customize`, invoked as `/law-student:customize`.